**Design note: governing and measuring parallel Claude Code work**

*Context.* A team is moving to parallel sessions, in which each engineer runs several Claude Code instances at once, every one in its own Git worktree on its own task. Until now an engineer worked on a single task and lost a significant part of the week to builds, tests and reviews. Under the new arrangement the job becomes steering, orchestrating and reviewing the sessions, and in time building and monitoring loops. The team needs controls and measures that match.

*Controls.* Output grows with the number of sessions, so governance has to come from configuration kept in the repository. Hooks and permission settings stored there apply to every session. Accountability remains with a person, because whatever a session does is logged and attributed to the engineer who ran it.

*Leading indicators.* There are two:

- Concurrent sessions per engineer while review quality holds. The count comes from the OpenTelemetry export.
- The portion of the day that goes to steering rather than waiting.

*Lagging indicator.* Track changes merged per engineer per week, and read that figure next to the rework rate, which is determined from the pull request (PR) history.

*Limit on session count.* The condition on review quality in the first indicator matches the rule for scaling up. Engineers start with two or three sessions and add more only while review keeps up, since the practical ceiling is how many streams one person can review properly.